`/v1/{endpoint}` is the API surface of Claude Platform on AWS, and it is the Claude API itself. Requests and responses therefore have the same shapes as on the first-party Claude API. Porting an integration means changing three items:

- The base URL, which becomes `aws-external-anthropic.{region}.api.aws`.
- The authentication method, which becomes AWS IAM (SigV4) or a Claude Platform on AWS API key.
- The `anthropic-workspace-id` header, sent on inference and resource requests.

Some platform features differ from the first-party API, so check those separately.